**Which neighbors make a mid-conversation system message valid?**

*First time using `role: "system"` inside `messages` on the Claude Messages API. Can I drop it anywhere?*

Not when it carries content (`text`, `tool_addition` or `tool_removal` blocks). Look at both sides. The entry before it must be a `user` turn, `tool_result` turns included, or an `assistant` turn ending in a server tool result. After it comes an `assistant` turn or the end of the array. This passes:

```json
[
  {"role": "user", "content": "Summarize the meeting."},
  {"role": "system", "content": "Keep summaries under five bullets."}
]
```

Other positions return a 400 error, for instance after an ordinary `assistant` reply, directly ahead of a `user` turn, or between a `tool_use` block and its `tool_result`. After a server tool result, only `text` blocks are accepted.